Wiping the data directory of the now-closed Claude Science desktop app, the folder that stores conversations, artifacts, and workspace files, deletes the member's work. It also deletes their custom connectors, the sign-ins for those connectors, and the keys and tokens saved under **Settings > Credentials**. The member stays signed in if the wiped directory is separate from the default data folder (`~/.claude-science/`, or `%USERPROFILE%\.claude-science\` on Windows).